During a slow network spell, a dental-scheduling startup onboarded one clinic and ended up with two records for it at Anthropic. The developer is sure that the signup code ran once, and he wonders which record is real.

The records are Claude Platform user profiles, which identify an end customer's API traffic. The Anthropic SDK can retry a request that times out, so a single create call can leave two profiles behind. The one to keep is the one whose ID the response returned. In Python:

```python
client = anthropic.Anthropic()

profile = client.user_profiles.create(
    external_user_details={"reference_id": "cust-8f2a1c", "country": "US"},
)

print(profile.id)
```

He stores `profile.id` on the clinic's customer record and sends only that ID on the clinic's requests. The duplicate does no harm, and he can delete it if he wants a tidy list.